**Promoting a colleague, then putting them in a group, via API: same request setup for both steps?**

*This is our Claude Enterprise (claude.ai) organization.*

The setup differs by one header. The Admin API's user management, launched in beta for all Claude Enterprise organizations on July 14, 2026, tied the header to the resource. Changing a member's role took no beta header, and neither did the other member and invite requests: listing members, looking them up by email address, removing them, and sending or withdrawing invites. Adding the person to a group is a group request, and managing groups, managing their membership, and reading custom roles all required this header:

```
anthropic-beta: ce-user-management-2026-07-13
```

The header carries the date 2026-07-13, one day before the announcement.